**Telemetry destination (Claude API)**

A telemetry destination in the Claude API is an OpenTelemetry destination owned by an organization. It defines four things: an OTLP/HTTP endpoint, the request headers sent with every delivery to that endpoint, what the exported spans contain, and which of the organization's workspaces it covers. Delivery isn't exclusive: the spans of a workspace go to every enabled destination that covers the workspace. The API represents it as a `TelemetryDestination` object.